**Odd one: `isinstance(stream, anthropic.Stream)` used to be true for my `client.messages.stream()` objects. On Python SDK 1.x that branch never runs. Is it a bug?**

It is an intended change. On 0.x, a compatibility shim made that check match and emitted a `DeprecationWarning`. The `anthropic` Python SDK 1.x removed the shim and the warning, so `isinstance(x, anthropic.Stream)` and the `AsyncStream` equivalent return `False` for objects from the `messages.stream()` helper. Test for the helper's own classes:

```python
from anthropic.lib.streaming import AsyncMessageStream, MessageStream

isinstance(stream, MessageStream)       # sync
isinstance(stream, AsyncMessageStream)  # async
```

`Stream` still has a use. Keep that check wherever the value really is a raw stream from `create(stream=True)`. Go through each `isinstance` call and pick the class according to which method produced the object.